**Better handling of results starts in the tool definition**

Parsing, sorting and slicing a tool's result in code goes better when the model knows the output schema in advance. In programmatic tool calling on the Claude API (code execution `code_execution_20260120` or later), `claude-opus-5-6` and other supported models attempt to deserialize a result that is declared as JSON, writing Python such as `rows = json.loads(await query_database({'sql': '<sql>'}))` and then `sorted(rows, key=lambda x: x['revenue'], reverse=True)[:5]`. The declaration, with as much schema detail as possible, belongs in the tool's `description`:

```json
"description": "Execute a SQL query against the sales database. Returns a list of rows as JSON objects."
```